Suppose a C# application should let Claude call tools, and the team would rather not write the execution loop by hand. Two layers cover this need. The Messages API of the Claude API provides tool use itself, and a beta helper can drive the loop of tool executions automatically. That helper is named `BetaToolRunner`. Both layers come in one library, the official Anthropic SDK for C#.

```csharp
using Anthropic.Models.Messages; // ToolUseBlock, ToolResultBlockParam (non-beta)
using Anthropic.Helpers.Beta;    // BetaToolRunner (beta)
```